`slack_grid_channel.slack` is an object in the Anthropic Terraform provider's `anthropic_beta_claude_tag_slack_workspaces` data source, found under `items.sources.environment_id`, `items.sources.guest_policy` and `items.sources.instructions`, the attributes that say which settings level a value comes from. It has two read-only strings. `channel_id` is Slack's identifier for the channel and starts with `C` or `G`, such as `C0456EFGH`. `workspace_id` is Slack's identifier for the workspace the channel is in and starts with `T`, such as `T0123ABCD`.

```
items.sources.guest_policy.slack_grid_channel.slack.channel_id
items.sources.guest_policy.slack_grid_channel.slack.workspace_id
```